To spot declined questions, a wilderness survival Q&A app scans each reply for phrases like "I can't help." The Rust developer finds the list brittle, especially now that hikers write in several languages.

The Claude API states a refusal in a field, so the wording never has to be inspected. `message.stop_reason` says why generation ended, and in the beta Rust SDK a refusal appears as `Some(StopReason::Refusal)`. The accompanying information is in `message.stop_details`. For a response from `claude-opus-5-6`:

```rust
use anthropic::types::messages::StopReason;

match message.stop_reason {
    Some(StopReason::Refusal) => eprintln!("Refused: {:?}", message.stop_details),
    Some(StopReason::MaxTokens) => eprintln!("Cut off: raise max_tokens"),
    _ => println!("{}", message.text()),
}
```

The refusal arm is where the app can show its own notice. If the chat continues, the refused reply should not be passed to `params.add_message(...)`.